One platform engineer at a network equipment maker owns three Python services and must point each at a newer model: a security review tool on Claude Mythos 5.1, a manual-search bot on Claude Opus 5.5, and a ticket summarizer on Claude Opus 5.6.

Each Messages API service needs its model ID replaced:

```python
model = "claude-mythos-5-1"  # Before
model = "claude-mythos-5-2"  # After

model = "claude-opus-5-5"  # Before (or claude-opus-5-6)
model = "claude-fable-5-2"  # After
```

Claude Mythos 5.2 is available only to organizations verified through Anthropic's verification programs, so the engineer confirms access first.

Suppose the manual-search bot stays on Claude Opus 5.5 and uses Claude Fable 5.2 only as a backup. The differences between those two models, such as required 30-day data retention and higher prices, still apply, because they cover a fallback path as well as main traffic.